The backend of a wedding-venue finder has a button labeled "Research these venues." Writing its click handler, the developer wonders whether the list of helper agents must be sent every time a couple presses it.

It does not. In Claude Managed Agents (beta), the `multiagent` block, which holds the roster of agents to delegate to and the workflows setting, is part of the agent definition made with `client.beta.agents.create`. The handler only starts a session, naming the agent and the environment, enabling `async_tools` and setting a `budget`. In the Python SDK, with `agent` and `env` created earlier:

```python
session = client.beta.sessions.create(
    agent=agent.id, environment_id=env.id, async_tools={"type": "enabled"},
    budget={"type": "limit", "max_list_cost": {"amount": "2500", "currency": "USD"}},
)
```

The amount is in cents, so `"2500"` caps the session at $25.00, workflow runs included. However many helpers the agent uses, the client creates one session and reads one stream.